**Q: I'm new to building coding agents on the Claude API. Claude Opus 5.6 spends ages on tests and builds. How do I nudge it to go faster, and when?**

Claude Opus 5.6 can spend a long time running tests, builds, and scripts. Anthropic supplies a slow-command reminder for this, a short text starting "One of your commands was slow. From now on, make slow commands finish sooner." Send it as a system message in the conversation, following three rules:

- Send it whenever a command takes longer than 15 seconds.
- Send it at most once per minute.
- Leave every reminder you send in the conversation history.

For example, if a build takes 40 seconds and no reminder went out in the past minute, your application sends one.